Alert rules should live somewhere they cannot die silently, which means the team's real alerting tool, with a human doing the installation every time. Claude can still improve those rules by drafting starters for a new service and by surfacing gaps in coverage or tuning needs after an incident. Anthropic's oncall-kit, an unmaintained reference implementation for Claude-assisted on-call, names this restricted role in detection "propose-and-tune only".